Ines runs IT for a chain of bike shops and is writing a script to tidy up staff accounts. It has to look people up by email, identify who is running it, and end a departed colleague's open logins.

Three PagerDuty REST endpoints cover this, each described in the pagerduty-api skill of Anthropic's claude-tag-plugins repository. `GET /users` lists users; `query` matches name or email, `team_ids[]` filters by team, and `include[]` takes `contact_methods`, `notification_rules`, `teams` or `subdomains`. `GET /users/me` returns the current user, but it works only with user-token auth, so Ines must run that call with a user token. `GET/DELETE /users/{id}/sessions` handles a user's active browser and app sessions, and it is an admin operation.

```
GET /users?query=<email>
DELETE /users/{id}/sessions
```